A junior analyst at a boutique advisory firm has to produce a spreadsheet comparing a client with its listed peers, and her firm has no house style for fonts or colors. She wants sensible starting values.

The comps-analysis skill, part of the market-researcher plugin in Anthropic's financial-services GitHub repository, teaches Claude to build comparable company analyses ("comps") and includes an optional Excel formatting checklist with defaults. The font is Times New Roman, at 11pt for data and 12pt for headers. Section headers use dark blue #17365D with white bold text. Column headers use light blue/gray #D9E2F3 with black bold text. Statistics rows use light gray #F2F2F2.

These values are fallbacks, because the checklist is meant to be adapted to user preferences. If her managing director later supplies a template with another font or palette, the font and the header and statistics formatting follow that template instead.